**Python SDK, Claude Files API: how do I inspect one file, and how do I remove it?**

Both operations take the file's ID, which is the `id` returned at upload. `retrieve_metadata` fetches information about that specific file, and `delete` removes the file from your workspace:

```python
file = client.files.retrieve_metadata(file_id)
print(file)

client.files.delete(file_id)
```

The first call gives you details about the file, such as whether it is `downloadable`, and not the file's content. A deleted file cannot be recovered, so checking the metadata first is a way to confirm that you have the right ID. Deletion is also part of updating content: files can't be modified after upload, so you upload a new file and delete the old one.